A craft brewery group runs a taproom ordering assistant on Claude, and its developer is hunting for a call that deletes one network range from those permitted to reach Claude. The IP allowlist Admin API (beta, header `anthropic-beta: admin-ip-allowlist-2026-10-22`) works on the list as a whole. It has one path with two methods:

```
GET  /v1/organizations/ip_allowlist   reads the organization's list
POST /v1/organizations/ip_allowlist   replaces the list in full
```

To drop a closed taproom, the developer reads the list, takes that one range out of `ip_ranges`, and posts everything that remains, together with the `ip_ranges_version` from the read. The same rule carries a risk. Every range missing from the `POST` body is removed, so a request that accidentally holds only part of the list can block the group's users and its other systems in one step.